A deal associate faces a folder packed with hundreds of contracts, and her company already has a separate tool set up for reviewing large batches. She wonders whether Claude will read them all itself, and what happens to the approvals it finds are needed. The diligence-issue-extraction skill in Anthropic's corporate-legal plugin sets the order. Before reading documents, Claude is told to check `ai-tool-handoff`. If the category is bulk and a tool is configured, it hands off first. Claude then reads documents, applies the materiality filter and extracts issues per category. Once the findings are written in house memo format, consents go to the closing checklist. Both conditions apply to the early handoff: the category must be bulk, and a tool must be configured.